Swapping in a newer ID is only half the fix when the Claude API rejects a zero data retention (ZDR) eligibility mark because the list version it named is no longer accepted. The customer first has to be checked again, this time against the newest version of Anthropic's eligibility list, and the mark on their user profile then names that version's `elst_` ID. A retired version causes this `400` error. A missing `platform-efs-attestation-2026-11-05` beta header, an unpublished ID, or no access to the list also returns `400`.